**Local verification of an MCP App: what it covers**

An MCP App (interactive UI that an MCP server renders inside a Claude conversation) can be partly verified on a developer's own machine. From the command line, the developer can confirm that the server advertises its UI in the way an MCP Apps host expects. That check has a limit: it does not show the interface on screen. Seeing the UI actually render requires the server to be hosted somewhere Claude can reach it.